**What happens when you run `claude setup-token`**

`claude setup-token` opens the same browser authorization flow that `/login` uses in Claude Code. After you approve access in the browser, the one-year OAuth token prints to the terminal. The command doesn't save the token anywhere, so copy it from the output and set it as the `CLAUDE_CODE_OAUTH_TOKEN` environment variable wherever you want Claude Code to authenticate with it.

```bash
claude setup-token
```